Six categories sort the pre-closing actions handed to an M&A closing checklist: third-party consents, shareholder/board action, regulatory filing, release/termination, escrow/holdback and closing deliverable. Besides its `category`, every handed-off action must state `item`, `source`, `blocking` and `severity`. An action counts as blocking by default, the exception being an agreement with a materiality qualifier. Severity uses 🔴, 🟠, 🟡 or 🟢 and is inherited from the upstream skill according to the severity-floor rule in the plugin's CLAUDE.md. These requirements define the handoff schema used by the closing-checklist skill in Anthropic's claude-for-legal corporate-legal plugin.